**Setup checklist for the Claude Enterprise Spend Limits API: do usage credits belong on it or not?**

That hinges on how your Claude Enterprise plan is billed. On a seat-based plan, put it on the list: usage credits have to be turned on as a prerequisite, using the toggle in claude.ai Organization settings. On a usage-based plan, leave it off, because those organizations don't need to set up usage credits for this API. If you aren't sure which type of plan you have, the support article "How am I billed for my Enterprise plan?" at https://support.claude.com/en/articles/11526368 explains how to tell. Under both billing types, the organization must be on Claude Enterprise, and calls need an Enterprise Admin API key.